**What an AI impact assessment is, according to the `aia-generation` skill**

Anthropic's GitHub repository anthropics/claude-for-legal contains the ai-governance-legal plugin, and one of that plugin's skills, `aia-generation`, runs an AI impact assessment (AIA). The work has five parts: structured intake, risk analysis, regulatory classification for each regime in scope, a diff for consistency with policy, and a recommendation with conditions.

The skill's instructions define the document by its purpose: "An AI impact assessment is a documented decision, not a form." A finished assessment answers five questions. What does the AI system do? How does it reach its outputs? Who is affected if it is wrong? What oversight exists? Is it okay to deploy?

This purpose separates the AIA from a privacy impact assessment (PIA). In the skill's framing, a PIA asks whether personal data is handled lawfully, and an AIA asks whether the AI system is designed and deployed responsibly. The two often need to run in parallel, and neither substitutes for the other.

The shape of the written assessment comes from the team that uses the plugin. During the cold-start interview, which is the plugin's first-run setup, a structure is learned from a seed impact assessment, a reference document that the team supplies. When that structure is present in the team's practice profile, the skill tells Claude to use it, so that the new assessment looks like the others the team produces. A default structure applies only if none was captured.